The project-artifact skill, from anthropics/claude-plugins-official, covers the proposal stage of a software project, when no pull requests are open yet. The Workstreams tab of the status page then holds the planned X.Y sequence (X for the stage, Y for parallel PRs within it), marked with `next` status pills. Per-PR detail reads "no commits yet — fills in once the branch is cut", and Claude does not invent commit SHAs.